Managed Agents on Claude Platform on AWS has classifier refusals in beta. A classifier refusal occurs when a safety check that runs on requests and responses declines a request. The beta covers Claude Fable 5.2, Claude Fable 5.1, Claude Fable 5, Claude Opus 5.6, Claude Opus 5.5, Claude Opus 5, Claude Sonnet 5.6, Claude Sonnet 5.5 and Claude Haiku 5.5. These are the same nine models that the Messages API lists on that platform.